**Interrupts and pending approvals in Claude Managed Agents**

An interrupt in Claude Managed Agents can close a custom tool call, which your application would execute, during the time someone is reviewing it for approval. The `user.tool_confirmation` that you send afterwards still returns HTTP 200. Nothing in that status code reveals the closure, so a client whose whole logic is to confirm, run the tool and send `user.custom_tool_result` ends up executing a call that is already closed.